**`batches.retrieve` in a polling loop (Anthropic Rust SDK)**

`batches.retrieve(&batch.id)` fetches a fresh copy of a batch from Claude's Message Batches API, including its `processing_status`. Calling it repeatedly until that field equals `MessageBatchProcessingStatus::Ended` is how Rust code waits for the batch. The loop below sleeps 60 seconds between calls and reassigns `batch`, which is therefore declared `let mut`. The handle `batches` is `client.messages().batches()`, and the sleep needs Tokio's `time` feature.

```rust
while batch.processing_status != MessageBatchProcessingStatus::Ended {
    tokio::time::sleep(std::time::Duration::from_secs(60)).await;
    batch = batches.retrieve(&batch.id).await?;
}
```